A property-management company has an agent that sorts maintenance requests every morning. After an infrastructure cleanup the job stopped, and it now shows as paused although nobody on the team paused it.

The platform did. In Claude Managed Agents (beta, header `managed-agents-2026-04-01`), a scheduled deployment creates sessions on a cron schedule using the resources it references, such as an environment and vaults. When session creation hits an unrecoverable error, for example `environment_archived_error`, `vault_archived_error` or `vault_not_found_error`, the trigger records a failed run and pauses the deployment.

The reason is readable on the deployment: `paused_reason.error.type` mirrors the failed run's `error.type`. A pause requested by a person sets `paused_reason: {"type": "manual"}`.

To recover, fix the referenced resource or update the deployment to use another one. Then unpause it, shown here with the Python SDK:

```python
client.beta.deployments.unpause(deployment.id)
```